**`medium` and `low` as starting effort levels**

`medium` is the default effort level on Claude Sonnet 5.6 and the usual place to begin testing after a migration. `low` is the starting point for code that previously ran without thinking:

```json
"output_config": {"effort": "low"}
```

The setting is `output_config.effort`, written `outputConfig.effort` in Java and PHP and `OutputConfig.Effort` in C# and Go. Try several levels and compare quality and cost on your own tasks, since a given level might not produce the same amount of thinking as it does on other models.